**"Needs approval" as a role cap on connector tools in Claude Enterprise**

"Needs approval" is a level at which a Claude Enterprise member's role can cap a connector tool. Under this cap, the member's personal approval menu for the tool in connector settings is limited to two choices, "Ask" and "Never." When the member asks Claude to use the tool in a conversation, the approval prompt appears without an "Always allow" option.